A help desk technician gets a ticket from a sales rep: the admin announced a new events brand an hour ago, yet it isn't in her app's settings. The brand is an organization design system, a set of brand files that an admin lists for Claude Desktop on third-party (3P) so that Claude follows it in designs and decks.

The first fix is a restart. When an admin changes the list of design systems, users see the new list once they restart Claude Desktop, and the rep has had the app open all morning. After restarting, she checks **Settings > Design systems**.

If the entry is still missing, the technician opens `main.log` in the app's logs folder and looks for the plugin's name with `unpinned`, `external`, or `unverified`.